**For scripted `claude -p` runs, I heard there's a stripped-down mode, but that my normal login won't work with it. Correct?**

Correct on both counts. Claude Code 2.1.81 added the `--bare` flag for scripted `-p` calls. It skips hooks, LSP, plugin sync and skill directory walks, and it fully disables auto-memory.

OAuth and keychain authentication are disabled in this mode, so `--bare` requires either the `ANTHROPIC_API_KEY` environment variable or an `apiKeyHelper` supplied via `--settings`. A later release, version 2.1.83, made `--bare -p`, which the changelog labels the SDK pattern, about 14% faster to the API request.